**Q: My Pinterest boards are a mess, with odd names and Pins in the wrong places. Can the MakeBox plugin for Claude help tidy them, and will it change things without asking?**

It can help, and it asks first. The `manage-boards` component of the MakeBox for Pinterest plugin reviews and organizes your Pinterest boards, their sections and the Pins you already have. The actions available are listing, creating, renaming, editing Pin text, moving and deleting. According to the plugin's marketplace listing, changes are always made with the user's approval, so a rename, a move or a deletion waits for your agreement.